Say an engineer is asked to automate a monthly cost report for a Claude organization. The call to the Usage and Cost Analytics API, which reports token usage and cost, is the second step of the work. Obtaining a management credential precedes it. That same sequence holds for other administrative jobs, such as managing members or reading activity records, in Claude Console and Claude Enterprise organizations. The credential to obtain at the start is an Admin API key or token.